# Decision guide: where to find a document mentioned in a Claude chat

The Claude Compliance API's Get chat messages endpoint returns the chat `id` and a `chat_messages` array. Each message has an `id` like `claude_chat_msg_abcd1234`, a `created_at` timestamp, and `content` made of `text`, `tool_use` and `tool_result` blocks. Documents are listed as metadata in separate fields, and the right field depends on where the document came from.

**If the user uploaded it, use `files`.** This list holds binary attachments, described by `id`, `filename`, `created_at`, `mime_type` (for example `application/pdf`) and `md5`. Download one with:

```
GET /v1/compliance/apps/chats/files/{claude_file_id}/content
```

The `md5` is a lowercase hex hash of the file's preferred downloadable variant, recorded when the file was uploaded. It is null if no hash was stored, so a comparison step needs to handle that case.

**If the assistant wrote or revised a versioned document, use `artifacts`.** An entry gives `id`, `title`, `version_id` and an `artifact_type` such as `application/vnd.ant.code`. The download path needs the version ID (like `claude_artifact_version_abc123`), not the artifact ID (like `claude_artifact_abc123`):

```
GET /v1/compliance/apps/artifacts/{artifact_version_id}/content
```

**If a tool produced a file, use `generated_files`.** Such files are not inside the `tool_result` block, whose `content` is limited to text. They are downloaded with:

```
GET /v1/compliance/apps/chats/generated-files/{claude_gen_file_id}/content
```

**If a tool returned an image or a link, it is omitted from the result.** What the `tool_result` block does offer is the tool's text, a `tool_use_id` that identifies the call it answers, and an `is_error` flag that is true when the tool reported an error.